**Q: My short prompt to Claude gives too little guidance, so I added detailed criteria for every option, and now the prompt is huge. Is there a way out of this bind?**

Yes, a parallelization workflow addresses this problem with complex single requests. A simple prompt might work, but it asks Claude to do a lot of analysis without proper guidance. Expanding it with detailed criteria for every option produces an enormous prompt that can confuse Claude, because it has to juggle multiple complex analyses simultaneously. The parallelization pattern splits the task into specialized requests, each carrying the criteria for just one option, runs them at the same time, and then sends the results to a final Claude request that aggregates them.